# Code review: Python summary of List User Activity rows

The function under review processes the parsed JSON from List User Activity (`GET /v1/organizations/analytics/users`), a beta Claude API endpoint for Claude Enterprise organizations that requires a `read:analytics` key. The response's `data` array holds `BetaAnalyticsUserActivity` rows.

```python
for row in body["data"]:
    tagged = row["claude_apps_tagged_request_count"] or 0
    unified = row["chat_cowork_unified_metrics"]["sessions"]
    accepted = row["claude_code_metrics"]["tool_actions"]["edit_tool"]["accepted_count"]
```

**Tagged requests.** The `or 0` hides a null. This count covers requests to Claude models that ran under a tag, across all products: a project request qualifies when the project has a tag, and any other request qualifies when its chat or session has one. Null arises when tags aren't available to the organization, the range is over 31 days, rows are grouped, the filter uses `rbac_group_id` or `project_id`, or the counts can't be read. A recent day's count can still grow, so avoid storing it as final.

**Unified activity.** Direct indexing can fail. `chat_cowork_unified_metrics` holds `chat` and `sessions` activity recorded while Chat and Cowork unified (Cowork's features inside claude.ai chat) was on. It can be null, and it is absent where that feature is not available.

**Tool proposals.** Claude Code reports accepted and rejected counts for four file modification tools, and the code reads only one.

```python
TOOLS = ("edit_tool", "multi_edit_tool", "notebook_edit_tool", "write_tool")

for row in body["data"]:
    tagged = row["claude_apps_tagged_request_count"]  # keep None
    unified = row.get("chat_cowork_unified_metrics")
    sessions = unified["sessions"] if unified else None
    actions = row["claude_code_metrics"]["tool_actions"]
    accepted = sum(actions[t]["accepted_count"] for t in TOOLS)
    rejected = sum(actions[t]["rejected_count"] for t in TOOLS)
```

**Headers.** The `anthropic-version` string header is optional on this endpoint, so the calling code may send it or leave it out.